**Q: `allowPty` in srt works on every platform, yes?**

No. In Anthropic Sandbox Runtime (`srt`), `allowPty` is macOS only, and it is not read on Linux or Windows.

On macOS it is a boolean, false by default, that allows pseudo-terminal (pty) operations. A command that allocates a pty of its own needs it. With the option on, the seatbelt profile (the macOS sandbox profile) carries `(allow pseudo-tty)`, along with read, write and `ioctl` on `/dev/ptmx` and `/dev/ttys*`.